# Controlling how much Claude Sonnet 5.5 thinks

The amount of reasoning Claude Sonnet 5.5 does is governed mainly by one setting, effort. Answer quality, latency, and cost all move with it. The level names carry over from Claude Sonnet 5, but the levels were recalibrated, so the same name yields a different amount of thinking on the newer model. The right level comes from a new sweep across your own evals, not from the value in your old configuration.

**Turning thinking down.** Choose a lower effort level. A system prompt line asking Claude Sonnet 5.5 to think less is an unreliable substitute.

**Skipping up-front thinking.** The model's lowest thinking setting makes it run without thinking up front:

```text
thinking: {"type": "between_tools"}
```

It is accepted at `high` effort or below.

**Turning thinking up.** At `xhigh` and `max`, both the thinking and the replies become much longer, so these levels belong only on work where you have measured better results. They also reject `between_tools`, which leaves no way to switch off up-front thinking there.

**Changing level mid-conversation.** There are two routes, with different effects on the prompt cache:

| Route | Prompt cache | Conditions |
|---|---|---|
| New top-level `effort` value on the next request | Invalidated | Applies to changes between requests |
| Per-message effort change | Kept | Beta; needs adaptive thinking |

The second route and `between_tools` don't combine. With `between_tools` active, a per-message effort change returns a 400 error, so a conversation that varies effort by turn has to use adaptive thinking.